`deferred` is a value of `tool.accept_decision` on the `agent.tool_execution` spans that Claude for M365 (the Excel, PowerPoint, Word and Outlook add-ins) sends to a custom OpenTelemetry collector. It marks six tools that start without being held for approval. Three can ask later. `execute_office_js` asks only if its script reaches a step that needs approval, such as a document change in "Ask before edits" mode or a mailbox search not yet allowed. `set_appointment_recurrence` and `update_writing_style` ask before writing. `store_blob`, `present_draft_email` and `present_draft_event` never ask. Custom collectors are available to Claude Enterprise organizations and direct-provider deployments.